Same workspace, same model, different results: a real-estate agency's web backend gets answers from Claude Opus 5.6, while its new Mac app for writing listings gets a 400 error. The backend uses a Developer API key. The Mac app uses App Attest, the keyless method for iOS and macOS apps, through the beta Claude for Foundation Models Swift package (OS 27 betas).

The explanation lies in the organization's retention arrangement, which is legacy zero data retention (Legacy ZDR). Claude Opus 5.6 and Claude Fable 5.2 are Covered Models, which require 30-day data retention. In an organization with Legacy ZDR, an App Attest app's requests to Covered Models return a 400 error, even if Developer API keys can call those models with Legacy ZDR. The working backend therefore doesn't point to a bug in the app.

Enabling 30-day retention for the app's workspace allows the requests, and also covers that workspace's Developer API key requests.